**When the cache lapses during a test run**

Long-running commands and tests can outlast the prompt cache in an agent built on Claude Opus 5.6. A developer calling the Claude API directly might notice, for instance, that the cache expired while the agent waited on a slow command. Anthropic's prompting guidance for this model matches that symptom to a specific remedy, which is using the 1-hour prompt cache.